**Q: Is `Refusing to execute batch script` a sign that my Python Agent SDK install on Windows is corrupted? And why can't the SDK just escape the arguments?**

Nothing is corrupted. The Python Claude Agent SDK refuses on purpose, as security hardening. To run a `.bat` or `.cmd` file, Windows rewrites the launch into a `cmd.exe /c` invocation. At execution time `cmd.exe` parses the entire command line again, which means a value passed as a CLI argument can end up executing injected commands.

Escaping isn't an option because no reliable escaping for `cmd.exe` exists. The SDK therefore raises a `CLIConnectionError` and asks for a native `claude.exe`. Versions of `claude-agent-sdk` before 0.2.124 didn't make this check.